**Once plugin-dev's complete settings example has loaded everything, what does it actually do with the values?**

Two things. The complete example in `parsing-techniques.md`, from the plugin-settings skill in Anthropic's plugin-dev toolkit for Claude Code, first logs the loaded configuration to stderr. It then uses a `case` statement on `MODE`, the value of the settings file's `mode` field, to choose a level of validation. The sample modes are `strict`, `standard` and `lenient`:

```bash
echo "Configuration loaded: mode=$MODE, max_size=$MAX_SIZE" >&2

case "$MODE" in
  strict)
    # Strict validation
    ;;
  standard)
    # Standard validation
    ;;
  lenient)
    # Lenient validation
    ;;
esac
```

Each branch in the example holds only a comment marking where that mode's validation belongs.